**Up to a day on a busy workspace**

Saving doesn't always put your own encryption in place right away. A workspace that is already serving traffic can need as long as a day before the new key applies. The choice also can't be reversed, and some features stop being available once it is made. All of this follows from selecting a customer-managed key under **Encryption key** for a Claude Platform workspace that uses Enterprise Frontier Safeguards, currently in beta.